Anthropic signs its hosted client identity for a listed set of issuers and for no others. An administrator who connects an MCP server to Claude Desktop on 3P with `"mode": "hosted"` (which requires Claude.ai sign-in) must therefore copy each issuer string exactly as the server's authorization server advertises it. The strings go into a JSON array in the `managedMcpServers` entry, and that array, mandatory in hosted mode, is `oauth.authorizationServer`.